An observatory's inventory script has listed plugins happily for months. Its maintainer adds a step that removes an obsolete plugin, using the same credential, and only that step is refused. He wonders whether the credential has gone bad.

The status code answers that. The Plugins API for Claude Enterprise returns `401` when the `x-api-key` header is missing or the key is not recognized. It returns `403` when the key is missing the scope, or permission, that the endpoint requires. He sees `403`, so the key is recognized.

These endpoints take an Enterprise Admin API key. `GET` endpoints accept the `read:plugins` scope, while `POST` and `DELETE` endpoints accept `write:plugins`, and some endpoints accept other scopes too. For `DELETE /v1/organizations/plugins/{plugin_id}` he uses a key with `write:plugins`. Had he seen `401`, the header or the key itself would need fixing.